Code review goes to a reviewer, test writing goes to a test agent, and a change across many files starts a dynamic workflow run. In Claude Managed Agents (beta), those rules are written in a lead agent's `system` prompt, and the block below says who may receive the work. It is the `multiagent` argument of the Python SDK's `client.beta.agents.create()`, passed with `name="Engineering lead"`, `model="claude-opus-5-6"` and the `agent_toolset_20260401` tool. On Amazon Bedrock only the `coordinator` type is accepted.

```python
multiagent={
    "type": "multiagent_20261001",
    "subagents": {"type": "enabled",
                  "predefined_agents": [reviewer.id,
                                        {"type": "agent", "id": test_writer.id, "version": 4},
                                        {"type": "self"}],
                  "inline_agents": {"type": "disabled"}},
    "workflows": {"type": "enabled", "predefined_agents": [reviewer.id],
                  "inline_agents": {"type": "disabled"}},
}
```